**`display_name` on Create Skill**

`display_name` is an optional form-data parameter of the Claude API's `POST /v1/skills` endpoint, typed as a string or null. It sets a human-readable, single-line label for the Skill, up to 255 characters long. The label is not unique, so two Skills can carry the same one. When the parameter is left out at creation, the API derives the label from the `name` field in the SKILL.md frontmatter. As a result, the returned Skill object always has a `display_name`.